**Why an implicit default-workspace membership is missing from the list**

When the implicit default-workspace membership fails to show up among a workspace's service account members in the Claude API, the omission is expected behavior. That membership is deliberately absent from the results of `GET /v1/organizations/workspaces/{workspace_id}/service_accounts`, and paging further with `next_page` will not reveal it. The beta endpoint that behaves this way is List Service Account Workspace Members.